`tres-onboarding` is the skill in the TRES Finance plugin for Claude Code that runs the full pipeline for a new entity. The steps come in a fixed order: wallets upload, data collection commit, balance validation, reconciliation gaps, cost basis (handled by `tres-cost-basis`), export and import of contacts for counterparties, and finally rollup rules. It is meant to run only when the user explicitly asks for full onboarding.